**How to Add the Claude Code Telegram Bot to a Group**

The Telegram plugin for Claude Code leaves groups off by default, and each group has to be enabled individually.

**1. Find the supergroup ID.** It is a negative number beginning with `-100`, and the Telegram UI does not display it. Either add @RawDataBot to the group temporarily, which dumps a JSON blob containing the chat ID, or add your own bot and run `/telegram:access` to see the groups it recently dropped messages from.

**2. Enable the group.**

```
/telegram:access group add -1001654782309
```

The group starts with `requireMention: true`. Three things then trigger the bot: a structured `@botusername` mention, a reply to one of the bot's messages, or a match against any regex in `mentionPatterns`.

```
/telegram:access set mentionPatterns '["^hey claude\\b", "\\bassistant\\b"]'
```

**3. Restrict or widen the triggers if needed.** The `--allow` flag limits which members can trigger the bot, and `--no-mention` makes it process every message.

```
/telegram:access group add -1001654782309 --allow 412587349,628194073
/telegram:access group add -1001654782309 --no-mention
```

**4. For `--no-mention`, turn off privacy mode too.** Telegram bots default to a server-side privacy mode that delivers only @mentions and replies from groups. This matches `requireMention: true`, so it normally goes unnoticed. To disable it, message @BotFather, send `/setprivacy`, pick your bot and choose Disable. Without that step, Telegram never delivers the other messages, whatever the local config says.

**5. Disable the group when you are done with it.**

```
/telegram:access group rm -1001654782309
```